The cold-start-interview skill of the `product-legal` plugin, in Anthropic's claude-for-legal repository, tells Claude to begin with a "fork-first" preamble. The fork is a choice between two setup paths, quick or full. This preamble comes before any other question and runs 3-4 short lines, no longer. It ends with "Quick or full? (Upgrade any time with `/cold-start-interview --full`.)" Claude is then instructed to wait for the user's pick before showing anything else.